**What shape should a schema take before a PHP, Ruby or Rust SDK sends it to Claude?**

It takes whatever shape the language uses for nested key-value data. A developer who wants Claude's reply to match a plain JSON schema writes an associative array in PHP, a nested hash whose keys are symbols in Ruby, or a `serde_json` value built with `json!({...})` in Rust. Every object in the schema needs `additionalProperties` set to `false`, and unsupported schema features return a 400 error. Whichever form it takes, the structured outputs schema ends up in the same place in the request: the `format` of the output config.